**No `fallback` block in a PHP response that was retried**

A non-streaming Claude message in PHP may come from a fallback model yet lack a `fallback` block, the marker of a handover. The reason is that the retry had no credit token: the block, and with it a filled `usage.iterations`, appears only for retries with one. Tokens also matter on failure. A 400 on a retry with a token prompts a single resend without it, and otherwise the error is raised. These rules come from the beta PHP `RefusalFallbackMiddleware`.